A freelance developer named Tomasz wrote a helper routine that he plans to offer to Anthropic's Terraform provider. He also wants to put the same routine into tools he builds for his clients, and he worries that signing Anthropic's paperwork would stop him.

The Individual Contributor License Agreement (CLA) v2.2 of the Anthropic Terraform project, found in `CLA.md` in anthropics/terraform-provider-anthropic, addresses this in its opening paragraph. It says: "It does not change your rights to use your own Contributions for any other purpose." Signing therefore leaves Tomasz's rights to reuse his own routine elsewhere as they were. The same paragraph describes whom the agreement is meant to protect. It says the agreement is for the protection of the contributor as well as the protection of the company, Anthropic, PBC, and its users.